**Q: I counted six slash commands in the Operations plugin from anthropics/knowledge-work-plugins, and I believe I have to trigger them myself. Is that right?**

Yes on both counts. The Operations plugin provides six slash commands, and each is an explicit workflow that you invoke. They are:

- `/vendor-review`, which evaluates a vendor
- `/process-doc`, which documents a business process
- `/change-request`, which creates a change management request
- `/capacity-plan`, which plans resource capacity
- `/status-report`, which generates a status report for leadership
- `/runbook`, which creates or updates an operational runbook

These differ from the plugin's skills, which are domain knowledge that Claude uses automatically when relevant. All six commands work standalone when you provide the context and details.